**Q: I'm starting a new project and have a mountain of papers to get through. A labmate told me Claude Science checks the citations in its literature reviews. Is that right?**

Your labmate is right. Anthropic's Claude Science product guide lists literature review and synthesis across primary sources as a use case, with citation verification performed by the background reviewer. This belongs to the stage the guide calls "Discover and plan." It describes that early-stage work as reading, reconciling and designing across three bodies of material: the literature, public databases and the lab's prior results. The guide's claim is that Claude Science compresses that cycle, and literature synthesis with verified citations is the first example it gives.